**Decision Guide: Does My Task Suit Claude?**

Begin by placing the task in one of the uses of Claude, from Anthropic: writing, learning, summarizing, coding, debate or brainstorming, translation, or image analysis. Four of those cases are worked through below, with the qualifications that apply to them.

**If the goal is to pick up a skill or a subject,** ask Claude to teach it. Cooking, programming, history and physical skills are all in range: you can ask how to make Pasta Carbonara, how to use a new Python library, what happened in 20th century Uruguayan history, or how to ride a pogo stick.

**If the goal is to write software,** treat Claude as a "pair programmer," meaning a partner who works on the code alongside you, a role in which it can be extremely helpful. Python is its strongest programming language. A project in another language is not ruled out, because Claude knows how to code in all the major ones.

**If the text is in the wrong language,** Claude can translate it, with a caveat. It knows more than a dozen languages, but its success in translating between them varies. English is the language it handles best, a result of its training data.

**If the material is a picture,** Claude can interpret the contents. Two typical requests are analyzing the data in a chart and describing what an image shows.

Tasks that involve drafting new text, condensing long text or testing an idea in conversation belong to the three remaining uses: writing, summarizing, and debate or brainstorming.